**Our collector logged a sandbox event with `unknown` for an SSH session, but the user swears no warning ever appeared. Did he miss it?**

He didn't miss anything. The `reason` `unknown` comes with no message in a Claude Desktop SSH session. It means that Claude Desktop asked Claude Code on the remote host about the sandbox and got no answer that it could read, so the sandbox isn't confirmed and shell commands can run outside it. To find out what's really happening, open a session on that host and ask Claude to run the two commands documented under "Check that sandboxing works". Claude Desktop 2.26454.0 or later makes this sandbox check.